**How to Add Tool Guidance and Process Rules to CLAUDE.md**

These steps follow Anthropic's guide "Using CLAUDE.md files: Customizing Claude Code for your codebase," published November 25, 2025. CLAUDE.md is the project file whose contents Claude Code includes in each conversation.

**Step 1: Describe a configured MCP server.** MCP (Model Context Protocol) servers extend Claude's capabilities, and an entry in CLAUDE.md helps Claude understand how to use one. The guide illustrates this with a sample for an organization that has a Slack MCP server:

```
### Slack MCP
- Posts to #dev-notifications channel only
- Use for deployment notifications and build failures
- Do not use for individual PR updates (those go through GitHub webhooks)
- Rate limited to 10 messages per hour
```

The channel and the limit are illustrative values. The pattern to copy is four items: where the server may post, what it is for, what it is not for, and its rate limit.

**Step 2: Look up permissions separately.** For setting permissions in Claude Code, the guide points to the settings.json documentation at code.claude.com.

**Step 3: Write a pre-change instruction.** The guide's template uses letters as placeholders for your own locations and components:

```
1) Before modifying code in the following locations: X, Y, Z
	- Consider how it might affect A, B, C
	- Construct an implementation plan
	- Develop a test plan that will validate the following functions...
```

**Step 4: Record the team's process.** Add your testing requirements, your commit message format and any approval steps. With these stated in advance, the guide says, Claude fits its work to how the team really operates instead of guessing.